**Our JSON schemas come from a generator that adds its own keywords. We feed them to structured outputs on Claude Sonnet 5. Anything to clean up for Claude Opus 5.6?**

Yes. Inspect the generated schemas and remove nonstandard keywords, `nullable` being one example, from output schemas and from strict tools. Changing the generator or post-processing its output keeps them from coming back.

Separately, anyone who uses structured outputs or strict tools should add handling for output that fails the schema, so your code needs a path for that case.

Both steps apply when you migrate from Claude Sonnet 5, Claude Sonnet 5.5, or Claude Opus 5.5, 5, 4.8, 4.7, 4.6, 4.5, or 4.1. Since editing a strict tool changes `tools`, apply that edit in new conversations.